**SSH environment (Claude Desktop, Code tab)**

SSH is the environment in Claude Desktop's Code tab that runs Claude Code on a remote machine you connect to over SSH. That machine might be one of your own servers, a cloud VM or a dev container. A task that is already running can keep going while Desktop is disconnected. One limit applies: with a Claude account, the task can stop when its sign-in expires.